With AWS credentials, deleting an external key config means signing the curl call through `--aws-sigv4` and `--user`, then adding the `x-amz-security-token` and `anthropic-workspace-id` headers. The config must no longer be referenced by any workspace. This is the Claude Platform on AWS form of Delete External Key, a beta organization endpoint of the Claude API.

```bash
curl https://aws-external-anthropic.$AWS_REGION.api.aws/v1/organizations/external_keys/$EXTERNAL_KEY_ID -X DELETE -H 'anthropic-version: 2026-10-21' --aws-sigv4 "aws:amz:$AWS_REGION:aws-external-anthropic" --user "$AWS_ACCESS_KEY_ID:$AWS_SECRET_ACCESS_KEY" -H "x-amz-security-token: $AWS_SESSION_TOKEN" -H "anthropic-workspace-id: $ANTHROPIC_AWS_WORKSPACE_ID"
```